A code reviewer at a sports statistics company blocks a pull request. The change makes an agent grade and revise its season recap reports against a rubric, and the reviewer suspects it will fail without some new opt-in header.

No extra header is needed. The change uses outcomes in Claude Managed Agents, where a `user.define_outcome` event gives a session a task and a rubric. The SDK automatically sets the `managed-agents-2026-04-01` beta header on all `client.beta.sessions.*` calls, and outcomes require nothing beyond it. This Python call carries the header already:

```python
client.beta.sessions.events.send(
    session_id=session.id,
    events=[{
        "type": "user.define_outcome",
        "description": "Write the season recap report",
        "rubric": {"type": "text", "content": RUBRIC_MD},
    }],
)
```

Here `session` came from `client.beta.sessions.create(...)`, which gets the same header, and `RUBRIC_MD` is the rubric's Markdown text.